To feed its own video or audio into a session, a Windows application on the Zoom Video SDK acts as a virtual camera or virtual mic. The video-sdk/windows skill in the partner-built Zoom plugin calls the approach the external source pattern and covers it through the Send Raw Video and Send Raw Audio examples. An application that instead needs the raw media from a session receives YUV420 frames for video and PCM for audio, which the skill documents under Raw Video Capture and Raw Audio Capture.